**Reusing the fraud-review shape for a different agent**

A team building something other than fraud review can still borrow the Claude Cookbook MongoDB Atlas design for Claude Managed Agents, because the pattern is not tied to one vertical. Two things change: the collection that the agent works on and the tools it is given. The structure around them carries over and grounds the new agent in MongoDB data. Little code is involved, since the link between agent and database is a custom tool backed by a few lines of Python `pymongo`.